Once a subagent in a Claude Managed Agents multiagent session finishes its assignment, its thread turns `idle`, so code that waits for `session.thread_terminated` as a completion signal will not receive it for that reason. A thread opened to consult the session's advisor does terminate when the consultation is complete. Among the beta webhooks, the one that reports an agent awaiting input in such a session is `session.thread_idled`.